Ben's retry logic resubmits a task whenever handing it to a pre-started process reports an error, and some tasks end up running twice. He uses the alpha `SpareProcess` from `prewarm()` in Claude's TypeScript Agent SDK v0.3.282 or later, and he treats every rejection of its `claimed` promise the same way.

The rejection message separates two cases. If it starts with `option_not_applied`, the session is running, but without the `model` or `maxThinkingTokens` he requested. After any other rejection the prompt hasn't run, so he should start the session with `query()` instead.

```typescript
async function needsFallback(spare: SpareProcess): Promise<boolean> {
  try {
    await spare.claimed;
    return false;
  } catch (err) {
    // true means the prompt hasn't run: start it with query()
    return !(err as Error).message.startsWith("option_not_applied");
  }
}
```